# Design Note: Delegation and Authority Among Claude Code Agents

Claude Code can hand work to sub-agents, run sessions in the background and pass messages between sessions. Releases from June 6 to June 10, 2026 widened delegation in some ways and set limits on it in others.

**Depth of delegation.** Version 2.1.172 (June 10, 2026) allowed a sub-agent to spawn sub-agents of its own, with nesting limited to 5 levels.

**Messages between sessions.** `SendMessage` relays messages from one Claude session to another. Version 2.1.166 (June 6, 2026) hardened this channel: relayed messages stopped carrying user authority. A receiving session refused relayed permission requests, and auto mode blocked them. A workflow should therefore not depend on one session relaying a permission request to another.

**Background edits.** Edits by a background session to a shared checkout are blocked until the session enters a worktree with `EnterWorktree`. Version 2.1.169 (June 8, 2026) began telling background sessions this, which avoided a wasted, rejected edit. The same release made background sessions keep `--ide`, `--chrome`, `--bare`, `--remote-control` and other flags when they were retired and then woken.

**Tool restrictions.** Deny rules name tools that may not be used. Version 2.1.166 let the tool-name position of a deny rule hold a glob pattern, and the pattern `"*"` denied all tools. Allow rules were treated more strictly and rejected globs that were not for MCP. Unknown tool names in deny rules produced a warning at startup.